Automatic caching in structured outputs keeps each compiled grammar for 24 hours from its last use. A grammar is what the Claude API produces when it compiles a JSON schema, and holding on to it makes subsequent requests with the same schema much faster. The caching happens on its own. Because the period is measured from the most recent use, a schema that is sent regularly stays cached. This applies to Claude Mythos Preview and to models with version 5.5 or lower, including Claude Haiku 5.5.